Evidence should come before complexity when a team decides between one agent and several, in Anthropic's view. The recommendation is to begin with the simplest design that does the job and to add to it only once evidence justifies doing so. Anthropic reports having seen teams spend months on elaborate multi-agent architectures and then find that improved prompting on a single agent gave equivalent results. The simplest-approach advice closes the January 23, 2026 article "Building multi-agent systems: When and how to use them."